Priya runs her coding sessions away from her laptop, partly in the cloud and partly on a runner that her company hosts itself, and she wants quicker turns in those sessions while she iterates on a checkout bug. Claude Code 2.1.271 added fast mode to Claude Code Remote sessions, a category that covers both cloud sessions and sessions on self-hosted runners. She has two ways to get it. The session can follow the fast-mode setting of the host, or she can type this in the session:

```
/fast
```

Both routes carry the same condition: fast mode applies only where her organization allows it. If her company has not permitted it, neither the host's setting nor the command turns it on.